An engineering director at a logistics company has given forty developers access to an AI coding agent, and she wants to know which mistakes usually slow such a rollout. Anthropic's guide on scaling agentic coding across an organization covers this in Chapter 5, "Avoiding common challenges to adoption." It says agentic coding tools, like any technology, can't be deployed successfully in a vacuum, and it names three ways to sidestep common problems in a Claude Code rollout. The first is to avoid the "do everything" trap, in which new users hand over massive, unbounded tasks; test-driven development is the proposed fix. The second is to overcome the context gap, which vague problem reports create, by over-sharing context. The third is to prioritize prompt engineering, which means learning to communicate effectively with the AI.